It is the first hour of a weekend hackathon, and Luis wants his coding agent to have Apollo's documentation available right away. He wonders whether he must first create credentials or configure something, since he has little time to spare.

According to its Claude marketplace listing, where it is named "GraphOS MCP Tools," Apollo GraphOS Tools needs neither. The listing states: "No authentication or setup is required — just point any MCP-compatible client at the endpoint and start building." The product is a hosted MCP server, and the client can be any that is MCP-compatible. Luis's one step is to point his client at the endpoint. His agent then has the server's three tools: `ApolloDocsSearch`, `ApolloDocsRead` and `ApolloConnectorsSpec`, which cover Apollo's official documentation and the Apollo Connectors specification.